**Q: Python snippet for adding a tool's output to my `messages` list in the Claude API?**

Append a user message whose content is a list holding a tool result block:

```python
messages.append({
    "role": "user",
    "content": [{
        "type": "tool_result",
        "tool_use_id": tool_use.id,
        "content": "15:04:22",
        "is_error": False
    }]
})
```

In this snippet, `tool_use` is the tool use block from Claude's response, and its `id` links the result to the request. The inner `content` is your tool's output as a string, here a time from a date and time tool, and `is_error` is False because the call succeeded. By this point `messages` should already hold the original user message and the assistant message with the tool use block.